`Diagnostics = new() { PreviousMessageID = ... }` is the expression that requests cache diagnostics in the Anthropic C# SDK for the Claude API. The feature is non-beta, which places the request on `client.Messages.*` and not on `client.Beta.Messages.*`. `CacheControlEphemeral` and `ContentBlockParam` are the other key types for the feature. Below, `previousId` stands for the message id being supplied.

```csharp
Diagnostics = new() { PreviousMessageID = previousId },
```